# Troubleshooting: token endpoint failures when Claude connects to a remote MCP server

## Connections fail some of the time

**Symptom.** Users connecting your OAuth-protected remote MCP server in Claude succeed on one attempt and fail on another, and your logs may show the request completing.

**Likely cause.** An OAuth endpoint is responding too slowly. Claude enforces these limits:

| Request | Claude waits up to |
| - | - |
| Discovery, registration, and token endpoints | 10 seconds |
| Refresh token requests | 30 seconds |

Once the window passes without a response, Claude treats the flow as failed. A server that finishes the work afterward doesn't change that outcome. Staying barely inside the limit isn't enough either: a token endpoint that needs several seconds to respond produces intermittent connection failures for users, so aim well under these numbers.

**What to check.**

1. If the token endpoint depends on slow downstream calls, make it return the HTTP response headers and body without buffering behind that upstream work.
2. Inspect whatever sits in front of the endpoint. A reverse proxy, an API gateway, or a web application firewall (WAF) may be holding the response.

## The token endpoint returns `415 Unsupported Media Type`

**Symptom.** Claude's request to `/token` is rejected with a `415` status.

**Likely cause.** Your web framework defaults to JSON-only body parsing. Claude sends both the first token exchange and later refresh requests as `Content-Type: application/x-www-form-urlencoded`, and `/token` must accept that type per RFC 6749 section 4.1.3.

**Fix.** Register a form-urlencoded body parser for the endpoint.